**Q: Last month Claude ran 5,000 web searches for us and 200 of them errored out. What should the search part of the bill look like?**

Expect $48 in search fees, plus tokens. The web search tool on the Claude API is priced at $10 USD per 1,000 searches, and a search that fails with an error isn't billed. That leaves 4,800 billable searches out of your 5,000, which comes to $48.

The fee is only one of two components. Content generated by the searches is charged at standard token prices for the Claude model you used, and the results count as input tokens. When you reconcile the month, check both items: the per-search fee and the token charges for the search content.